An architecture studio's agent posts drawing-review reminders to Slack and logs snags in Linear. The developer has two tokens and plans to save them on the platform, delete the local copies and read them back whenever needed.

Half of that plan matches Claude Managed Agents. Slack and Linear are reached through MCP servers declared in the agent config, and every declared server needs a credential of its own. Credentials live in a vault. The developer picks an existing vault or makes one with `vaults.create()`, then calls `vaults.credentials.create()` once for the Slack server and once for the Linear server.

Reading them back is the part that fails. Vault credentials are write-only, so the stored token values cannot be retrieved later. If the studio needs those tokens for another purpose, the vault cannot be the place that it fetches them from.